**The three tier profiles in math-olympiad**

The math-olympiad skill, a competition-math solver with adversarial verification in anthropics/claude-plugins-official, gives each model tier a short profile in its file `model_tier_defaults.md`. For Haiku it says "Width compensates for per-sample noise" and places the leverage in scaffolding, the structure built around the model. Sonnet is described in one word: "Balanced." Opus gets the label "Depth," on the reasoning that each Opus sample is strong, so the investment should go into making the adversarial verification pass harder.